An alumni directory is adding Claude login to thousands of old profiles. The quickest route seems to be an upsert on email address, or having the authentication library merge accounts for it.

Either shortcut could let a user into another person's account, because a database might match addresses that aren't the same. With Sign in with Claude (beta), don't upsert on the address or let a library link by email unless it follows every rule of the account-linking step, Step 5. Among them: look up accounts by the ID token's `email` claim, ignoring case, then compare each result with the claim in code.

1. Lowercase only A to Z in both addresses. Built-in case functions might change other letters too.
2. Require the whole addresses to be identical, with dots and anything after a `+` kept.

So `ana.ruiz@example.com` differs from `anaruiz@example.com`, and a differing account is left unchanged.